**Worked example: do 4,000 characters of Japanese fit in a Claude Tag Bundle's instructions?**

A support lead at a Claude Enterprise organization has translated her team's guidance into Japanese. Her editor counts about 4,000 characters, and she wants to store the text as the instructions of a Claude Tag Bundle through the Update Bundle request of the Claude Tag API (beta, and limited to Enterprise organizations).

**Step 1: measure in the right unit.** The ceiling is 10,000 bytes of UTF-8. Characters aren't the unit. Typical Japanese characters take three bytes each in UTF-8, as this Python check shows:

```python
text = "あ" * 4000
print(len(text))                  # 4000
print(len(text.encode("utf-8")))  # 12000
```

At 12,000 bytes the text is over the limit, and the update would return `400`.

**Step 2: shorten it.** She edits the draft down to 3,200 such characters, or 9,600 bytes, which leaves 400 bytes for line breaks and anything else. Text in `instructions` replaces the stored value as sent, with no trimming, so she removes stray blank lines at the end herself.

**Step 3: look for what the editor doesn't display.** A pasted paragraph can carry control characters, directional formatting characters, or runs of invisible characters, and any of these also produces `400`. Her tabs, line feeds, and carriage returns are safe, since they aren't classed as hidden. The hidden-character check, like the check that non-empty text has a visible character, is skipped only for text identical to what is already stored, and a new translation doesn't qualify.

**Step 4: send and test.** The field is `instructions`, spelled `Instructions` in C# and Go. Sessions already running hold on to the instructions they began with, so she tries the Japanese version in a newly started session.